**Q: What goes into the session-creation call in the Sentry autofix quickstart (anthropics/claude-quickstarts)?**

For each Sentry issue, `src/fixer.ts` calls `sessions.create` to start a Claude Managed Agents session with five things:

- the repository to fix, mounted as a `github_repository` resource;
- the Sentry MCP server's `mcp_oauth` credential, attached through a vault with `vault_ids`;
- a dollar budget;
- the kickoff message, passed in `initial_events`;
- `metadata.sentry_short_id`, which holds the issue's short ID, such as `SHOP-1A`.

That last field is the dedupe key. The host stores nothing itself, so the session's metadata is what says which issue the session is for, and Sentry's webhook retries don't start a second fix.